agreement-starter-pack is a skill in Propper, the e-signature plugin in the Claude marketplace. It installs a library of ready-to-use agreement templates. According to the plugin's listing, the library holds a mutual and a one-way NDA (non-disclosure agreement), contractor and consulting agreements, an SOW (statement of work), an MSA (master services agreement), an offer letter, a waiver, and a settlement release.